**Does changing the model in one Cowork project change it everywhere?**

*We use Claude Desktop through our company's own model provider. I assumed the model picker was global, so switching it in a project would affect all my chats. Is that right?*

No. When an organization deploys Claude Desktop with its own model provider, a Cowork project remembers the model you pick in it. Tasks you start on that project's page begin on that model. Your other tasks and chats are unaffected and keep the models they have.

The place where you start the task matters: the remembered choice applies to tasks started on the project's page.